The `anthropic-beta` header and the `thinking.block_binding` field must both be allowed by any proxy that filters requests to the Claude API when you upgrade self-hosted Claude Managed Agents from 0.16.0 or earlier. If the proxy doesn't permit them, model calls from the new release can fail. One item is a request header and the other is a request field, so check the proxy's rules for each. When allowing them isn't possible, the alternative is to turn off earlier thinking.